The steps for configuring Anthropic, acquiring and using a token, and scoping a federation rule in Workload Identity Federation for the Claude API hold for any SPIFFE implementation whose JWT-SVIDs (signed workload identity tokens) include `iss` and `iat`. The implementation-specific work is setting up the OIDC discovery endpoint and JWT-SVID retrieval. SPIRE's configuration instructions cover only SPIRE, so with a non-SPIRE SPIFFE issuer those two tasks are done according to that issuer's own documentation.